**I keep about 60 file IDs in my database. Can I look them all up at once without paging through my whole Claude workspace?**

Yes. The list endpoint of the Claude Files API accepts `ids[]` query parameters, up to 100 file IDs per request, so 60 fit in a single call. A larger set has to be split into groups of 100 or fewer.

This mode has different rules from an ordinary paged list. You can't send `page` or `limit` together with `ids[]`, so drop both if your listing code adds them automatically. The response always arrives as one page, with `next_page` set to `null`, which means no follow-up request is needed for that group of IDs.